The team behind a language-practice app wants automated tests that never call the real API, so an engineer is writing a fake server that imitates Claude's streamed replies. She needs to know what to emit and in which order.

A Claude Messages API stream (a request with `"stream": true`, answered with server-sent events) always follows the same sequence:

1. `message_start` comes first. It holds a `Message` object whose `content` is empty.
2. The content blocks follow, each as `content_block_start`, one or more `content_block_delta` events, and `content_block_stop`.
3. One or more `message_delta` events report top-level changes to the final `Message`.
4. A single `message_stop` event closes the stream.

Because a stream can have more than one `message_delta`, her fake server should include a case with several of them. The practice sentences belong in the content blocks, not in `message_start`.